**Q: As far as I remember, skills support in MCP is still just a draft proposal being argued over. Should I wait until it's settled?**

That picture is out of date. SEP-2640, the Skills Extension proposal for the Model Context Protocol (MCP), has Final status, and it was merged on September 13, 2026. The result is the official Skills extension, identified as `io.modelcontextprotocol/skills` and kept in the `modelcontextprotocol/ext-skills` GitHub repository.

The Skills Over MCP Working Group maintains it, and the group's current work centers on three things: implementation support, interoperability, and evolution of the published extension. Final status therefore doesn't mean the extension is frozen, since evolving it is part of the group's ongoing work, with changes recorded in a decision log.